A data analyst opens Claude on her Ubuntu workstation, but no session will start. The app tells her to reinstall Claude. She asks the help desk to do so twice, and nothing changes.

The cause to look for is a mount option. Claude Desktop on third-party (3P) on Linux must be allowed to run programs from `~/.config/Claude-3p`. If that folder sits on a file system mounted with `noexec`, which blocks programs from running there, sessions can't start. The app's advice to reinstall doesn't help in this case.

The help desk should check how the file system that holds `~/.config/Claude-3p` is mounted and allow programs to run from that folder. Administrators who deploy the offline `.deb` package (Ubuntu 22.04 or later) should make this check on each device before installing, along with the disk space check.